**Before I script a project cleanup through the Compliance API: does it touch sessions?**

I figured sessions were safe because the session endpoints are read-only. These are projects in the new projects experience, on Claude Enterprise.

**Answer:** They aren't safe from that script. Read-only means the session endpoints can't delete a session, but deleting a project in the new projects experience through the Compliance API also deletes its remote sessions. The same thing happens when a user deletes such a project: the sessions of its conversation and its threads go with it. The remote session endpoints then stop returning those sessions, and the transcripts aren't recoverable through the Compliance API. Have the script export any transcript you want to keep before it deletes the project.